A desktop program for preparing 3D prints opens a browser for the Claude login, then asks the company's server every few seconds whether the login has finished. The server receives the redirect, sees that `state` matches, and hands the program a session.

This design lets accounts be stolen, and Sign in with Claude (beta) rules it out. `state` is the random value that ties a callback to its request, but a match doesn't show who approved. An attacker can start a sign-in in their own copy of the program, send the link to someone else, and be signed in as that person once they approve. The back end must not receive the callback and send the result to a waiting app, by polling or any similar route. The sign-in has to be completed on the device that started it, with the program receiving the callback itself.